**Q: I've spent a year getting another AI assistant to know me. If I switch to Claude, do I start from zero? And if I leave later, am I stuck?**

No on both counts. Memory, the information Claude keeps about you from chats, can be transferred in both directions between Claude and other AI providers. To bring context in, use Claude's built-in memory import, available on Free, Pro, Max, Ultra, Team, and Enterprise plans on the web and Claude Desktop, except for Enterprise organizations on the legacy memory experience. To take context out, export your Claude memory, either as a backup or to migrate to another service. Imports are experimental, so Claude may not always incorporate everything you bring over.